**Why did Anthropic create Agent Skills at all?**

Anthropic created them to close a gap that it kept meeting while building and deploying agents. As the company put it in a January 22, 2026 article, "agents have intelligence and capabilities, but not always the expertise to effectively tackle real work." Agent Skills are its answer: organized collections of files that package domain expertise, such as workflows, best practices, and scripts, in a format agents can access and apply. Anthropic says the effect is to turn a capable generalist into a knowledgeable specialist.